**Our CI has no human to run `ant auth login`. After Terraform creates an Anthropic workspace, how can the agents configuration authenticate to it?**

Let the configuration that creates the workspace also create a federation rule (`anthropic_federation_rule`) for that workspace. The second configuration, which manages the Claude Managed Agents resources, then uses that rule as the source of its credential.

One extra resource is required in the first configuration: add the rule's service account to the workspace with `anthropic_workspace_service_account`. Two configurations are needed because the Anthropic Terraform provider (beta) signs in before planning and the credential decides the workspace. In the pipeline, select a Workload Identity Federation profile with `ANTHROPIC_PROFILE`, and set `workspace_id` in the second provider block so the provider stops if the credential acts elsewhere.